**One of my clients wants a longer liability cap than our house standard, but I don't want that changing how every other engagement is handled. Where would it go in the product-legal plugin?**

Put it under "Matter-specific overrides" in that matter's `matter.md`. The matter-workspace skill in Anthropic's claude-for-legal product-legal plugin defines this heading as "Any deviation from the practice-level playbook that applies to this matter and only this matter." The template gives three illustrative examples:

- "LoL cap: client requires 24 months, not house standard 12."
- "Tone: relationship-preserving — counterparty is a strategic partner."
- "Governing law: must be English law, not Delaware."

The first one, a client-required cap that differs from the house standard, matches your case.